**Q: Benchmarking latency with and without message threads. For the baseline, what switch makes the Claude SDK's tool runner go unthreaded?**

Set it when you create the runner. The beta tool runner uses a message thread by default (threads are the Claude API beta that keeps the conversation server-side), so your baseline has to opt out explicitly:

| SDK | Runner without a thread |
| --- | --- |
| Python | `tool_runner(..., thread=False)` |
| TypeScript | `toolRunner({ ..., thread: false })` |
| C# | `ToolRunner(parameters, tools, thread: false)` |
| Go | `BetaToolRunnerParams{DisableThread: true}` |
| Java | `ToolRunnerCreateParams.builder().thread(false)` |
| PHP | `toolRunner(..., thread: false)` |
| Ruby | `tool_runner(..., thread: false)` |

Go's flag is inverted: you pass `true` to disable the thread, whereas the other SDKs pass a false value.